**After the components are built, what checks the plugin as a whole in plugin-dev's creation workflow?**

The plugin-validator agent does. Phase 6 of `/plugin-dev:create-plugin`, called Validation & Quality Check, begins by running it over the Claude Code plugin you've built. The agent looks at five areas: manifest, structure, naming, components and security. Claude reviews the resulting report and then addresses any critical errors. Warnings are treated more selectively, since the command tells Claude to fix the ones that indicate real problems.